For a cheese shop's pairing adviser, the instructions to Claude are several pieces of text, and the Java code wraps each piece in a general-purpose content block before adding it as a system message. The Claude API's Java SDK v3 (API version `2026-10-21`) drops the wrapper, because system blocks are now plain `TextBlockParam` objects rather than `ContentBlockParam`.

```java
// v2
builder.addSystemMessageOfBlockParams(List.of(ContentBlockParam.ofText(textBlock)));

// v3
builder.addSystemMessageOfBlocks(List.of(textBlock));
```

Beta code ends up with the same method name, since v2's `addSystemMessageOfBetaContentBlockParams` also becomes `addSystemMessageOfBlocks`. The beta blocks have the type `BetaSystemMessageParam.Content.SystemMessageContentBlock`, and they are created with `ofText`, `ofToolAddition`, or `ofToolRemoval`.

System messages also have a content class of their own in v3, `SystemMessageParam.Content`. That is the class `addSystemMessage` now takes when it is given a content object.